**How new-experience projects appear as sessions**

The conversation of a project in Claude's new projects experience, and every thread in it, shows up in the Claude Compliance API (Claude Enterprise only) as one or more remote sessions. They are attributed to the project's owner through `user`, and `agent_id` stays `null`. Recognize them by a `claude_project_id` that begins with `chan_` and a `product_surface` of `claude_projects`. Threads that execute on a user's own machine may additionally be returned by the local session endpoints, and the API offers no field for matching that local session to the remote one.